Yuki's export tool downloads Artifact versions without trouble until it reaches one built from several files. The response is a `422` with the error code `multi_file_unavailable`, and nothing is saved.

On the Compliance API's Download Code Artifact Version Content endpoint, `GET /v1/compliance/apps/code/artifacts/{artifact_id}/versions/{version_id}`, the fix, when the error message suggests it, is the query string `multi_file_format=zip`. This asks for a ZIP archive whenever a version cannot be returned as one file, for example because it contains more than one. The archive includes an index, `files.json`, that describes which files it holds and which it omits.

One exception matters. A Claude Doc's or a Claude Sheet's version never comes back as a ZIP, and a multi-file one gets the same error either way. For those, Yuki fetches the Doc's text or the Sheet's data from `GET /v1/compliance/apps/code/artifacts/{artifact_id}/content?multi_file_format=zip`.